**Project and artifact activity for an organization**

Artifact activity arrives as `Page<AnalyticsArtifactActivity>` from `GET /v1/organizations/analytics/artifacts`, and the Anthropic Rust SDK reaches it in one step from the analytics resource: `client.organization().analytics().artifacts().list(ArtifactListParams)`. Project activity is nested more deeply. Its endpoint is `GET /v1/organizations/analytics/apps/chat/projects`, its result is `Page<AnalyticsProjectActivity>`, and the accessor chain mirrors the URL segments, giving `client.organization().analytics().apps().chat().projects().list(ProjectListParams)`.

```rust
// params: ArtifactListParams -> Page<AnalyticsArtifactActivity>
client.organization().analytics().artifacts().list(params).await;
```